So that a label such as "risk: high" means something specific, a briefing on a litigation matter draws its risk calibration and relevant stakeholders from `CLAUDE.md`. Three more files describe the matter itself: the event log in `matters/[slug]/history.md`, the narrative intake in `matters/[slug]/matter.md`, and the structured row in `matters/_log.yaml`, with `[slug]` standing for the matter's identifier. All four sit under `~/.claude/plugins/config/claude-for-legal/litigation-legal/`, and they are the context loaded by `matter-briefing`, a skill in the litigation-legal plugin of Anthropic's claude-for-legal repository.